**Zoho Books in the year-end mode of tax-season-organizer**

For year-end 1099 work in Zoho Books, the tax-season-organizer skill of Anthropic's Small Business plugin calls `list_contacts` with `contact_type=vendor`. It reads `track_1099`, Zoho's own 1099-eligible flag, and takes `tax_id_type` or tax ID presence as the signal that a W-9 is on file. It then runs `list_expenses` per `vendor_id` for the tax year, summing `total` by payment year. The connector has no bill object and no vendor-payment list, so vendors paid through bills are invisible. When the business uses bills, Claude is told to say so and ask for the Payments Made or Vendor Balances export from Reports.